Homework is due out on Monday, and a calculus lecturer is pulling exercises from three old textbooks. None of them line up with the chapter Claude just typeset from his notes, and the difficulty jumps around.

Claude can generate practice materials that complement the course content, with exercises organized by difficulty and appropriate scaffolding or solution frameworks. Continuing the same conversation, he can write:

```
Create a separate homework assignment document with 15 integration by parts problems organized by difficulty. Include worked solution templates showing the u and dv selection, but leave the actual integration steps blank for students to complete.
```

The request fixes the number of problems, their ordering and how much help students get. The templates show which parts to choose as u and dv, and the students carry out the integration themselves.